The maintainer of a terminal coding agent built on the Claude API has found two ways his code changes past conversation: it removes `tools` on some turns, and it moves a `role: "system"` message into the top-level `system` field. He plans one pull request for both.

Both changes matter for preserved thinking, where a replayed `thinking` block passes the prefix check only if the conversation before it is unchanged. Shipping the fixes together loses information, though. If the number of broken conversations falls, he cannot tell which fix produced the improvement, and if one fix causes trouble, he cannot revert it alone.

The working method is one cause per diff. He fixes the tool removal, measures again, and then fixes the moved system message in a second diff with its own measurement.